An inherited homework tutor on Claude Opus 4.6 gives Claude a fixed token allowance for reasoning, and the new maintainer wonders whether to keep tuning that number. The allowance belongs to extended thinking, selected in the Messages API by setting `thinking.type` to `"enabled"`. Claude then thinks against a token budget. The `budget_tokens` field is required with this type, and `display` and `block_binding` (which needs the `thinking-binding-controls-2026-08-01` beta) are also accepted.

Extended thinking is deprecated. Where a model accepts both `"adaptive"` and `"enabled"`, `"adaptive"` is the one to use, and Claude Opus 4.6 accepts both. The maintainer should therefore switch the tutor to adaptive thinking, where Claude determines whether and how much to think:

```json
{"thinking": {"type": "adaptive"}}
```

The `budget_tokens` field goes away in the change, since it is not among the fields of the `"adaptive"` type.